**Somebody edited one of our service accounts. Does the audit event say what actually changed, or only that something did?**

It can tell you what changed. The `platform_service_account_updated` activity in the Claude API's compliance feed, `GET /v1/compliance/activities`, has an optional `updates` array. Every entry gives three things: `type`, the service account field that changed (`description`, `organization_role` or `unspecified`), plus `previous_value` and `current_value`, both strings. A role change might look like this entry:

```json
{
  "type": "organization_role",
  "previous_value": "developer",
  "current_value": "admin"
}
```

Because `updates` is optional, your code should also cope with records that omit it. `service_account_id` identifies the account that was updated.